**Q: Do I need to set up my own S3 bucket before using a managed memory store with Claude Managed Agents on Amazon Bedrock?**

No bucket is required. A memory store's backend says where its memories are kept, and in the beta Amazon Bedrock Memory Stores API the backend type `BetaManagedAgentsMemoryStoreBackend` is defined as `BetaManagedAgentsManagedMemoryStoreBackend`. That object is identified by its type field:

```
type: "managed"
```

With this backend the service itself manages the memories. You do not supply an S3 bucket, and nothing gets mounted in the sandbox. The backend is set when the store is created and is never changed after that.